**Q: If a Plugin in one of our organization's marketplaces has no install setting of its own, what decides how it's treated? Also, why is that field empty on some rows?**

The marketplace's `default_installation_preference` field decides it. In the Claude API's beta Plugins API for Claude Enterprise organizations, this field on an organization plugin marketplace is the organization-wide setting given to every Plugin in that marketplace that lacks a setting of its own. The named values are `required`, `auto_install`, `available` and `not_available`, and a value the API doesn't yet name is returned as stored.

The empty rows belong to members: for a member's personal plugin marketplace the field is null. You can read it on each object returned by `GET /v1/organizations/plugin_marketplaces`.